# Troubleshooting: errors or missing output with `display: "titles"`

Thinking titles are streamed status lines describing Claude's current work while it reasons. They are a beta option on the Claude Messages API, chosen with `thinking.display` set to `"titles"`. The entries below cover requests that fail and requests that produce no titles.

**A 400 error, and the request has no beta header.** The value `"titles"` is accepted only alongside `thinking-display-titles-2026-12-01`. Add that header to each request.

**A 400 error on Amazon Bedrock's `bedrock-runtime` endpoint, with the header present.** On this endpoint, Claude 4.6 and earlier models might refuse the header. When that happens, drop the header and switch to a different display value.

**A 400 error on every request that carries the header.** Check whether your organization is HIPAA-enabled. Titles are not eligible for HIPAA readiness, and in such an organization the header alone triggers the error. The fix has two parts: remove the header, and set `display` to something other than `"titles"`.

**No titles on a non-streaming call.** When a request is unable to receive titles, and not streaming is one such case, the API treats `"titles"` as `"omitted"`. Change the call to stream.

**A streamed thinking block with no titles.** This can be normal. A block may contain several titles or none at all, so display your own progress indicator until the first title comes in.